**Question:** New to this. The Claude model I call just answers straight away and never seems to reason first. Is there a switch?

**Answer:** There is. Some models think only when the request asks for it. On such a model, if it supports adaptive thinking, set the `thinking` parameter of the Messages API request to this value:

```json
{"type": "adaptive"}
```

That turns on adaptive thinking, in which Claude determines for each request whether to think and how long to spend. The setting is safe to keep if you later change to a model that thinks by default, because the same request works there too. Even with it on, an easy factual question can come back without a thinking block.